For greater visual density, a report built with Anthropic's initiating-coverage skill can draw on ten extra charts, numbered 19 through 27 plus 35. In order they are Customer Acquisition Trends (chart_19), Unit Economics Evolution (chart_20), Product Roadmap Timeline (chart_21), Geographic Expansion Map (chart_22), R&D Investment Trends (chart_23), Sales & Marketing Efficiency (chart_24), Working Capital Trends (chart_25), Debt Maturity Schedule (chart_26), Ownership Structure (chart_27) and Analyst Price Target Distribution (chart_35). Together they form the optional list in Step 4B of Task 4.